**Stopping a self-hosted Managed Agents worker gracefully**

A graceful shutdown of a self-hosted Claude Managed Agents worker means sending SIGTERM and waiting 30 seconds or more before a hard kill. Your own code has to turn SIGTERM and SIGINT into cancellation. Python code cancels the task that runs `run()` or `handle_item()`, and TypeScript code aborts the `signal` given to the worker. Go code cancels the context, which can come from this call:

```go
signal.NotifyContext(ctx, os.Interrupt, syscall.SIGTERM)
```

This wiring falls to the developer because the SDK class `EnvironmentWorker` registers no handlers of its own.